**Announcement for Slack users: what you can still adjust about Claude**

From now on, the platform team configures Claude in Slack through the Claude Tag API, a beta for Claude Enterprise organizations. We have turned on Claude Tag read-only mode, which blocks some edits made by hand in claude.ai and Slack. This is what it means for you.

**Locked.** You can't turn Claude on or off (`enabled`) or change the guest policy (`guest_policy`). This holds for channels, group direct messages, workspaces, and the Slack defaults (Claude Tag's **Slack** page in claude.ai). Edits to `instructions` or `model` are refused too, with one exception covered next.

**Still yours.**

- The reply mode (`reply_mode`) can be changed by hand.
- On a group direct message, you can edit `instructions` or `model`, provided you do it in Slack.
- A Claude Tag setting that the API doesn't manage can be changed by an organization owner and by other people who can save it on a channel.
- If you can edit a channel, you can change what that channel's own Bundle holds. A Bundle carries things such as instructions, repositories, plugins, credentials, and domains, so an edit can affect what Claude can use in the channel. Other Bundles are created and edited in claude.ai by organization owners and Claude Tag admins, and some other people can make limited changes.

**Starting in a new channel.** Please don't ask an administrator to set the channel up in claude.ai's administrative settings, because that is refused. Three ordinary actions can set it up instead: using Claude there for the first time, saving an allowed setting on it, or adding Claude to it in Slack (unless Claude is off there). After any of these, the channel can appear in the API's list of channels that our team works from.